**A supported model, your own loop and a current SDK**

Before changing any code so that slow custom tools reply at once and report back later, confirm three things. First, does the chosen model support the feature? Second, do you have your own tool loop, where your code answers the tool calls that Claude makes? Third, if you send requests with the SDK or the CLI, are you on the latest version? These are the conditions for making tool calls async with the Claude API's async tools.